**Can a disabled telemetry destination be tested?**

A telemetry destination that is disabled can still be tested in the Claude API, so there is no need to enable it first just to see how it answers a span. The caller puts the disabled destination's ID in the path and sends the same request as for any other destination. That request goes to the beta Test a Telemetry Destination endpoint, `POST /v1/organizations/telemetry_destinations/{destination_id}/test`.